**Subagent result header in Claude Code**

Subagent results got a new format in Claude Code 2.1.277, released September 18, 2026. When a subagent's result reached the main agent, it arrived under a header marking it as subagent output, and the result itself was indented. The purpose was that text inside a subagent's result cannot pass as the session's own instructions.